Relevance to the current task is what brings a package of expertise into play for an agent in Claude Managed Agents (beta). An agent given spreadsheet expertise, for example, draws on it automatically when a task involves an Excel workbook. The origin of the package makes no difference: Anthropic's pre-built `xlsx`, a bundle your team uploaded, and a folder from a mounted GitHub repository all follow this rule. Each of them is a skill.